Claude for Work (the Team and Enterprise plans) and the Anthropic API are among Anthropic's commercial products. Claude Free, Pro, Max and Ultra are consumer products, and Claude Code falls on the consumer side when it is used from an account on one of those plans. Anthropic describes data handling for consumer products separately, in the consumers collection at privacy.claude.com.